**Avoiding the same explanation at the start of every Cowork session**

Retyping your background, your conventions, and your preferences each time you open a Claude Cowork session isn't necessary. If the guidance should hold across your account, put it in **Global instructions**. If it concerns only the work in a single folder, write it in a `CLAUDE.md` file inside that folder. Cowork's collective term for these account-level and folder-level directions is standing instructions.